**Sending several results for one tool call (Claude Messages API)**

To deliver a tool's output in stages, a caller of the Claude Messages API can leave the call open and add further results in later `user` messages. This works only for a custom tool defined in the request, and only when the model invoked it directly. Calls made from code execution do not qualify. Any request that does this must declare the `wait_20261101` tool as well. The setting that leaves the call open is the value `"running"` in the `status` field of the `tool_result` block.

```json
{"type": "tool_result", "tool_use_id": "toolu_04", "content": "Step 1 of 3 finished", "status": "running"}
```